A solo in-house counsel at a regional grocery chain dislikes tools that classify her disputes silently. She wants to see the suggestion, understand the reason and keep the final say on whether a demand letter becomes a tracked file.

The `/demand-draft` skill in the litigation-legal plugin of Anthropic's claude-for-legal repository is written that way. It tells Claude to present the materiality call, meaning the judgment on whether a demand warrants a tracked matter, in this form:

> Materiality heuristic: [result]. [One-sentence reason.]
> Create a tracked matter in `~/.claude/plugins/config/claude-for-legal/litigation-legal/matters/_log.yaml`? (default: [yes/no])

She sees three things: the heuristic's result, a single sentence of reasoning and a yes or no default. Deciding materiality is on the skill's list of things it does not do. In its words, "The heuristic offers a default; the user's call is the record." She can answer no to a default of yes.